The `Anthropic(...)` constructor in the Anthropic Python SDK accepts `api_key`, and the default for that argument is `os.environ.get("ANTHROPIC_API_KEY")`. Writing it out, as below, has the same effect as leaving it off.

```python
import os
from anthropic import Anthropic

client = Anthropic(api_key=os.environ.get("ANTHROPIC_API_KEY"))
```

So that the key isn't stored in source control, consider python-dotenv with the line `ANTHROPIC_API_KEY="my-anthropic-api-key"` in a `.env` file.